To test the full moderation pipeline of Anthropic's cookbook "Content policy enforcement with Claude" on its labeled ad creatives, product listings, and comments and reviews, use this command in `capabilities/content_moderation/`:

```bash
python evaluation/run_eval.py
```

For an explanation of the schema, rule language, engine, compiler, LLM assertions, extraction, adding rules from plain English, domain swap and evaluation, the file to open is `guide.ipynb`. The code for the rule engine and for the two stages that call Claude is found in `engine.py` and `pipeline.py`.